A webpage supplies its own title and address, and both can end up in front of Claude when it browses through the Claude API's browser use tool (`browser_toolset_20260801`). Passing the API's length and character checks does not make such values safe, since those checks set only a floor. Two precautions stay with your application: clean up URLs that came from the page, and think about shortening or removing titles that seem suspicious. The channel that carries these values is the `browser_state` block, the tab report that the API turns into readable text, so treat it as a route for prompt injection.